**Testing a blocking PreModelSwitch hook**

A PreModelSwitch hook that blocks a model (Claude Code v2.1.251 or later) can be verified by requesting that model from a session currently on a different one. For a hook that refuses Opus 4.6 by exiting with code 2, run:

```
/model claude-opus-4-6
```

If the hook works, Claude Code keeps the current model and reports that a PreModelSwitch hook blocked the switch. The message the hook wrote to stderr is given as the reason.